**Q: With several agents active in one Claude Managed Agents session, can I look at just one agent's activity, or is everything mixed together?**

You can look at one agent at a time. In a multiagent session, each agent works in a session thread, and every thread has its own event stream. That lets you read a single agent's events directly.

Threads support several operations: listing them, reading their events, interrupting them, and archiving them. You can also handle tool permissions across threads. A subagent's thread stays available until you archive it, which lets the delegating agent send it follow-up messages. Managed Agents is in beta and uses the header `managed-agents-2026-04-01`.